Priya runs the deployment pipeline for a logistics company. Months ago her team created an identity for their build bot, and its note still says "temporary test," which confuses every new hire. She wants to fix that one record without touching the others.

The Claude API has an Update Service Account endpoint for this. A service account is a named non-human identity in an organization, and each one has an ID. Priya sends a `POST` request with that ID in the path:

```
POST /v1/organizations/service_accounts/{service_account_id}
```

The `service_account_id` path parameter is a string naming the account to change, for example `svac_01SDCCSbTxrXDpWc1phhtcfK`. The new `description` goes in the JSON body. Her request needs an OAuth access token carrying the `org:admin` scope, because Admin API keys are not accepted here.